**Port 5432 rule between Claude apps gateway and RDS for PostgreSQL**

Port 5432 on the database security group must be open to the gateway's security group for Claude apps gateway on AWS to reach its store, an Amazon RDS for PostgreSQL instance. The gateway service also has to run in the same VPC as the DB subnet group. When the rule is missing, or the service sits outside the database's VPC, the gateway exits during boot with a Postgres connection-timeout error.